Cardboard, an AI video editor available as a Claude marketplace plugin, can both add elements to a video and alter the picture, according to its listing. The additions are word-by-word captions, animated titles, music, sound effects and a voiceover. The picture changes are reframing to keep the speaker in shot, removing the background and changing the look with a color grade.